**`ExtraHeaders` for `X-Api-Key` in the C# SDK v13**

`ExtraHeaders` on `ClientOptions` is how you set `X-Api-Key` yourself in v13 of the Anthropic C# SDK, the version that uses Claude API version `2026-10-21` and sends keys as `Authorization: Bearer`. Use it when a proxy or gateway reads `X-Api-Key`. Setting `ApiKey` and `AuthToken` to `null` stops a credential found in `ANTHROPIC_API_KEY` or `ANTHROPIC_AUTH_TOKEN` from going out as well.

```csharp
AnthropicClient client = new(
    new ClientOptions
    {
        ApiKey = null,
        AuthToken = null,
        ExtraHeaders = new Dictionary<string, string> { ["X-Api-Key"] = apiKey },
    }
);
```